**The Explore subagent in Claude Code**

Explore is a built-in Claude Code subagent, a fast agent optimized for searching and analyzing codebases. Its purpose is file discovery, code search, and codebase exploration. Claude delegates to Explore when it needs to search or understand a codebase without making changes, which keeps the exploration results out of your main conversation context. Explore's tools include Bash and MCP tools. Edit, Write, and NotebookEdit are excluded.